Priya is a backend developer at a logistics company. She spends most of her day in Claude Code, but whenever she needs to check how a table is laid out or work out why a query misbehaves, she leaves it for a separate database client. She wants to do that database work where she writes her code.

Her data lives in CockroachDB, and the CockroachDB plugin for Claude Code fits the problem. Listed in the Claude plugin marketplace, it connects Claude Code directly to CockroachDB clusters for hands-on database work. The listing names four kinds of task: exploring schemas, writing SQL, debugging queries and managing clusters. To try it, Priya installs the plugin with `claude plugin install cockroachdb` and sets her connection environment variables.